**OpenText SDP: An MCP Server Built Into OpenText Delivery Products**

OpenText SDP is a plugin listed on the Claude marketplace. Its purpose, as the listing states it, is to connect AI assistants to OpenText delivery products so that they can securely search, create, and update work items and delivery data.

The connection uses the Model Context Protocol, abbreviated MCP. The marketplace listing describes OpenText SDP as the official MCP server for OpenText delivery products, and it says where that server lives: it is "embedded directly inside the product, with no local proxy or additional process required." A team using the plugin therefore has no separate proxy or extra process to run alongside the OpenText product in order to use the server.

Access begins once the server is enabled. From that point, AI tools have real-time access to three kinds of content: the user's backlog, work items, and delivery data. The access covers both reading and writing, which matches the three actions in the plugin's stated purpose. Searching is a read, while creating and updating are writes.

Authentication takes one of two forms, OAuth 2.1 or API access keys. The listing ties this directly to authorization, stating that every action respects the user's existing workspace permissions. By the listing's account, then, the read and write access that an AI tool gains through OpenText SDP operates within the permissions that the user already holds in the workspace.